A data analyst is building addresses for Zoom's past-meeting lookups and notices that one identifier starts with a slash. He escaped it once, as he does for every value, and wonders whether that is enough.

It is not. The API Architecture reference in the Zoom Plugin, a partner-built Claude plugin in Anthropic's knowledge-work-plugins repository, states that meeting UUIDs (the identifiers of specific meeting instances) that begin with `/` or contain `//` must be double URL-encoded in Zoom REST API paths such as `/v2/past_meetings/{uuid}`. All other UUIDs are encoded once. Its example shows the difference:

```
UUID:          /abcABC123==
Single encode: %2FabcABC123%3D%3D
Double encode: %252FabcABC123%253D%253D
```

The double-encoded form is the required one for this UUID. He checks each identifier for a leading `/` or an embedded `//` and encodes the matching ones a second time.